**Restriction on `claude_tag_user_id` grouping**

`group_by[]=claude_tag_user_id` breaks out Claude Tag (Claude in Slack) cost by Slack user ID in the legacy Claude Enterprise endpoint `GET /v1/organizations/analytics/user_cost_report`. It cannot be combined with `group_by[]=rbac_group_id`, and it cannot be combined with the `rbac_group_ids[]` filter. A request using it leaves both RBAC group (team) options out, as this one does:

```bash
curl -G https://api.anthropic.com/v1/organizations/analytics/user_cost_report \
    -H 'anthropic-version: 2026-10-21' \
    -H "Authorization: Bearer $ANTHROPIC_API_KEY" \
    -d 'starting_at=2026-09-01T00:00:00Z' \
    -d 'group_by[]=claude_tag_user_id'
```